Working in a local or SSH session in the **Code** tab of the Claude desktop app, you install a Claude Code plugin by picking it in the plugin browser and assigning it to your user account, the current project, or local-only scope. The browser opens from the **+** button beside the prompt box. Menu labels vary: choose **Add plugins** when it's there, otherwise **Plugins** followed by **Browse plugins**, falling back to **Manage plugins** when that entry is absent.